**Close reading: a coordinator's system prompt, sentence by sentence**

In a Claude Managed Agents (beta) multiagent session, the coordinator decides for itself when to delegate, and its `system` prompt steers that decision. The prompt below belongs to a "Research lead" on `claude-opus-5-6` whose roster holds a `claude-haiku-5-5` worker and a copy of itself.

> "Plan the work. Delegate each independent, reading-heavy question to Web researcher, one self-contained task per spawn, several in parallel."

"Web researcher" is the worker's agent `name`, used as written. The sentence fixes what gets delegated (questions that stand alone and involve much reading), how it is packaged (one complete task for each spawn) and how it is scheduled (several at once).

> "When there are more questions than a few spawns can cover, start a workflow run that gives each to Web researcher."

Here is the switching rule. A handful of questions goes out as subagent threads; a larger number goes to a workflow run, with the same worker taking each question.

> "Keep verification and the final synthesis for yourself; spawn a copy of yourself only for a sub-analysis that needs your full capability."

Checking and the final write-up stay with the lead, and copies are the exception. The lead's `description` matches this: "A copy can be spawned to own one large sub-analysis."

Verification needs tools, and the lead's Python definition supplies them:

```python
tools=[{"type": "agent_toolset_20260401",
        "default_config": {"permission_policy": {"type": "auto"}},
        "configs": [{"name": n, "enabled": True} for n in ("web_fetch", "web_search")]}],
```

With `web_fetch` and `web_search` enabled, the lead can open sources on its own. Its `default_config` carries nothing except the permission policy. The worker's differs: it adds `"enabled": False`, which limits the worker to the tools its `configs` list names.